Warehouse pickers use a handheld assistant built on Claude Opus 5. During the evening rush a supervisor wants answers cut down to fit a glance at the screen, and the developer wants that switch to leave the shift's cached conversation usable.

Prompt caching in the Claude API depends on an unchanged prefix, so the top-level `system` field stays byte-identical with its `cache_control` breakpoint. The new instruction travels as a mid-conversation system message, a `role: "system"` entry placed after the cached history:

```json
"system": [{"type": "text", "text": "<stable core>", "cache_control": {"type": "ephemeral"}}],
"messages": [
  ...history,
  {"role": "user", "content": "..."},
  {"role": "system", "content": "Terse mode enabled - keep responses under 40 words."}
]
```

Here it follows a user message and comes last, which is a valid position. Claude Opus 5 accepts it with no beta header, subject to platform support. It is not available on Claude Sonnet 5.